**Zoom Calendar user settings: which scopes, and are there admin versions?**

There are three endpoints, all acting on the authenticated user's calendar settings, and only one has an admin version listed. Per the granular OAuth scopes reference in the Zoom plugin from Anthropic's knowledge-work-plugins repository, getting a specified setting uses `calendar:read:setting` and listing all settings uses `calendar:read:list_settings`. Neither of those read scopes appears with an `:admin` variant. Patching the specified settings is the exception, since the reference lists both `calendar:update:setting` and `calendar:update:setting:admin` for that endpoint.